An agency builds the same 3D printing troubleshooter for five printer brands, and every brand runs Claude somewhere different. The troubleshooter has to search only that brand's support sites, and the lead developer wants one design that works for all five clients.

The Messages API is the choice. It is the only API whose web domain restrictions are listed on all five platforms: the Claude API, Claude Platform on AWS, Claude Models on Google Cloud (Anthropic managed), Claude Models on Google Cloud (Google managed), and Microsoft Foundry. Its status is Available on each one, for all models. The developer sets `allowed_domains` on the `web_search` or `web_fetch` tool in each request and swaps the hosts per brand.

Managed Agents would not cover every client. Its domain restrictions are in Beta and listed only on the Claude API, Claude Platform on AWS, and Claude Models on Google Cloud (Anthropic managed).